**`$.store.delete` in a Claude Code mod**

`$.store.delete` clears a value that a Claude Code mod saved in `$.store`, the key-value store that persists between sessions on the user's machine. A mod is a plugin whose JavaScript code hooks into Claude Code events. The call takes the key the value was saved under. A mod that wrote a counter with `$.store.set('count', count)` removes that saved count with this line:

```javascript
$.store.delete('count')
```